# Troubleshooting: a directory already occupies a memory store's path

**Applies to:** Claude Managed Agents (beta, Claude API) on self-hosted sandboxes, where your worker mounts memory stores under `/mnt/memory/`.

**Symptom:** a directory such as `/mnt/memory/user-preferences` exists when the worker claims a session. The worker fails a work item if anything is already at a store's path, even an empty directory.

**Cause 1: the previous worker was killed.** A killed worker runs no teardown. Its store directories remain on disk, and edits that had not been synced are lost. Stop workers gracefully instead. After a graceful stop during a session, or after the session's work item is stopped, the worker still uploads new and changed files and removes the store directories. That path sends no deletions, so a memory that the agent deleted survives in the store unless an earlier sync had already deleted it there.

**Cause 2: the marker file was disturbed.** Every store directory holds a file named `.anthropic-memory-store`, which ties the directory to its store. When the marker is missing or altered and the directory still holds files, the worker doesn't sync the directory, and it doesn't remove the directory on finishing with the session. Check whether the marker is intact, and leave it in place in future sessions.

**Cause 3: another session is using the same store on this filesystem.** Two sessions that attach one store need an identical path, so they cannot mount it on one filesystem at the same time. Give each session its own filesystem. Running one sandbox per session provides that automatically, and a single host can run many such sandboxes.